# How to submit an MCP SEP as an author

These steps follow the pull request workflow that SEP-1850 defined for the Model Context Protocol (MCP) when it was accepted on 2025-11-28. A SEP is a numbered MCP proposal, and a sponsor is the Core Maintainer or Maintainer who champions it through review. SEP-1850 is a historical record and does not reflect later changes.

1. **Write the draft.** Create the file in the MCP specification repository with `0000` standing in for the number, which is not yet known:

   ```text
   seps/0000-{slug}.md
   ```

2. **Open a pull request.** Include the draft SEP along with any supporting materials.

3. **Ask for a sponsor.** Choose candidates from the Maintainers list in `MAINTAINERS.md` and tag them.

4. **Swap in the real number.** When the pull request number is known, amend the commit so that the file is renamed, and update the two header values:

   ```text
   File name:  {PR-number}-{slug}.md
   Header:     SEP-{PR-number}
   Header:     PR: #{PR-number}
   ```

5. **Wait for assignment.** A sponsor who agrees to take the proposal assigns themselves and updates the status to `Draft`. That update is the sponsor's step in the workflow.

Two files in the repository support authors along the way. The contributor-facing instructions are in `docs/community/sep-guidelines.mdx`. For a concise reference on formatting, naming, sponsor responsibilities and acceptance criteria, consult `seps/README.md`. SEP-1850 requires both of them to reflect the workflow and to stay in sync with each other.